Anthropic's guide "Using LLMs to secure source code" (May 27, 2026) recommends that a vulnerability-scanning sandbox have network access only during setup. In that phase, the team pulls dependencies, builds, installs tools, deploys the target, and runs the existing tests to confirm everything works. The environment is then snapshotted and its network access removed. While scanning is under way, traffic is allowed only to the model API, routed through a local proxy. Each run begins by loading the snapshot, so every scan starts from the same clean slate.